**Route name, tunnel domain, path**

The route name, the tunnel domain and the server's path are the three pieces of a connector URL for a Claude Enterprise MCP tunnel, joined in that order. The domain comes from the tunnel's page in claude.ai. In `https://docs.abc123.tunnel.anthropic.com/mcp`, the route is `docs`, the domain is `abc123.tunnel.anthropic.com`, and the path is `/mcp`. Such a URL identifies a single MCP server, and each server reached through the tunnel needs one custom connector.